**Q: Our contact at the customer is an engineer, not an admin. Can he submit the ZDR application from our link?**

A: Only if he's an admin of the customer's Anthropic organization, since no one else can apply for zero data retention (ZDR) from an enrollment link sent by a Claude Platform vendor. If he isn't, the link needs to reach someone who is. A customer that has no Anthropic organization yet can create one from the link itself. And if Anthropic has already approved this customer, there is no second application: the customer simply links the user profile you created for it.